A `thread_fingerprint_mismatch` response (HTTP 400) names the fixed fields that a request changed in a message thread, the beta feature in which the Claude Messages API stores a conversation between turns. The fields it guards are:

- `model`
- `tool_choice`
- `thinking`
- `mcp_servers`, apart from each server's authorization token
- `context_management`
- `output_config`
- the `skills` in `container`
- top-level `cache_control`
- the set of `anthropic-beta` values

Each of these needs the same value on every request of the thread.